A logistics company screens its dispatchers' Claude prompts through an in-house scanning service. After that service crashed one morning, every dispatcher started getting errors, yet the service's logs showed no incoming traffic even after a restart.

This is the circuit breaker in Inference hooks, the Claude Enterprise feature that holds prompts and tool calls for an allow or deny verdict from your AI security server. Sustained webhook failures attributable to your server trip the breaker, and enforcement stops. Your server is no longer contacted for users' requests, and your **Failure handling** choice applies to every inspected request.

Because this company selected **Block the request**, its users stay blocked until the breaker resets. The developer can confirm the cause on the Inference hooks settings page, where **Endpoint status** reads Tripped and **Circuit breaker tripped** shows when it last happened.